**Token redemption (self-hosted Agent Proxy)**

Token redemption is a call from Claude Code's self-hosted Agent Proxy to Anthropic; on some API routes the proxy redeems a session's token for an Anthropic token, which the Anthropic API accepts directly. The call can carry the request's unredacted path, without its query string. When a runner (the pod, VM, or container that takes a session) registers, the call carries the secret that the runner starts with.